In the month-end-prep skill of Anthropic's Small Business plugin, the worked P&L (profit-and-loss) narrative closes with a watch list, a numbered set of things for the owner to follow in the coming month. According to the example, this list should be specific and actionable. It gives "keep an eye on expenses" as the kind of generic advice to avoid. One item in the sample list, by contrast, tells the owner to lock in a rate on beeswax if possible.